New account first, federation rule updated next, old account archived last: that is the order you want when renaming a service account that a federation rule targets, because the Anthropic Terraform provider handles a rename as a replacement. The setting that produces this order is `lifecycle { create_before_destroy = true }`, and adding it to the service account is step one. Three applies follow. One turns deletion protection off on its own, one changes the name, and one restores `deletion_protection = true`.